**When an embedding platform's model choice beats managed settings**

An administrator may find that managed model settings lose to the configuration of a platform that embeds Claude Code, while the managed list of permitted models is still enforced. Both results are expected. The host wins on model configuration, and the managed `availableModels` allowlist keeps applying until the host provides its own. This behavior holds on embedding platforms that set `CLAUDE_CODE_PROVIDER_MANAGED_BY_HOST`.